Your saved password or token goes to a self-hosted server's web API when you connect that server to Claude Code's `/ship` and `/steward`, the commands that work on pull requests from your session. For this reason, an untrusted server should never be connected. If you want the two commands to stop sending the credential, open `~/.claude.json`, find `codeHostReads`, and replace the `yes` under it with `no`.